Automatic import is a Claude Desktop feature for fleets that move from MDM, a bootstrap server, or in-app configuration to the Enterprise Admin Console. When it is on, the app copies each user's earlier work on the same device so that the work appears under the organization. Users aren't asked first. The copy happens once on each device, the next time the app starts after the user signs in to the organization.